Seeing the words `DROP DATABASE` on screen alarms the new hire at a 3D-printing quote service. She ran the team's backup check, two short lines appeared, and the prompt returned.

That output is the expected result. When a backup of self-hosted Claude Managed Agents is test-loaded on Docker Compose, the command first drops any existing second database named `${POSTGRES_DB}_restored` and creates it again. Success looks like this, with no error after it:

```
DROP DATABASE
CREATE DATABASE
```

Had an error followed, she would fix its cause and run the same command again, with no separate drop step.

Her last task is deleting the test database, from the stack's Compose directory:

```bash
docker compose exec -T postgres sh -c 'psql -U "$POSTGRES_USER" -d postgres -c "DROP DATABASE ${POSTGRES_DB}_restored"'
```

The stack keeps running throughout, and no server is started on the test database.